The `running` status after a `session.error` event is expected while scripts are open in a Claude Managed Agents session with async tools (beta, header `managed-agents-2026-04-01`). The cause is that many errors stop the agent but leave its scripts open. This is true of many errors rather than all of them. A developer who wants those scripts to end interrupts the agent.